Plugins kept in a Git repository can be listed in Cowork next to plugins from other marketplaces, with no difference in how they are installed. Cowork needs the repository's address, given either as a full URL like `https://github.com/owner/repo` or, for GitHub, as the short `owner/repo`. You enter it on the **Plugins** page after selecting **Add marketplace**.